Sofia, a QA analyst, keeps a scratch file of prompts she has already sent to Claude Code. Whenever she needs one again, she switches windows, finds it and pastes it back in.

Claude Code has built-in shortcuts for moving through command history, which replace that scratch file. Three actions do the work:

- `history:previous`, bound to Up, moves to the previous history item.
- `history:next`, bound to Down, moves to the next history item.
- `history:search`, bound to Ctrl+R, opens history search.

For something she sent a moment ago, Sofia presses Up until it appears, and Down if she goes too far. For an older prompt she presses Ctrl+R and searches. These keys are the defaults; the action names are what she would use when customizing shortcuts in `~/.claude/keybindings.json`, which `/keybindings` opens.